Mei keeps the approval logic for her company's support tool in its own TypeScript module, apart from the code that starts the agent. She wants the compiler to check the function's shape, and she has been guessing at the parameter types.

The TypeScript Claude Agent SDK exports a type for this purpose, `CanUseTool`, from `@anthropic-ai/claude-agent-sdk`. A function of that type is the callback that receives Claude's tool approval requests and questions, and it is passed in the query options as `canUseTool`.

```typescript
import type { CanUseTool } from "@anthropic-ai/claude-agent-sdk";

const handleToolRequest: CanUseTool = async (toolName, input, options) => {
  // Prompt the user here, then return allow or deny
  return { behavior: "deny", message: "User declined" };
};

const options = { canUseTool: handleToolRequest };
```

The third argument, `options`, includes `{ signal: AbortSignal, suggestions?: PermissionUpdate[] }`. Here `signal` is the cancellation signal, and the optional `suggestions` are proposed permission updates that avoid prompting the user again.